# Worked example: three failures on a first Claude API integration

A developer writing raw HTTP calls to the Claude API hits three errors in a row and resolves each from the response.

**First attempt: 400.** The response body reads:

```json
{"type": "error", "error": {"type": "invalid_request_error", "message": "max_tokens: Field required"}, "request_id": "req_011CSHoEeqs5C35K2UUqR7Fy"}
```

The outer `type` is `"error"`, the nested `error` object gives the category in `type` and the detail in `message`, and `request_id` sits at the top level. The message names the problem: `max_tokens` is absent. It is one of three required parameters, along with `model` and `messages`. The same 400 status would have come from malformed JSON, an empty `messages` array, or a wrong type such as a string in place of an integer. The developer adds `max_tokens` as a positive integer, confirms that `messages` has at least one entry, and decides to validate the request structure before every send.

**Second attempt: 400 again.** This time the message has the form ``Unexpected value(s) `<value>` for the `anthropic-beta` header.`` The text cannot show which of two causes applies, because the Claude API uses it both for a nonexistent value and for one the organization is not enabled for. The developer finds a misspelling in the header value and corrects it.

**Third attempt: 404 `not_found_error`.** Three explanations fit this status: an unknown endpoint, a model that is not found, or a model that is unavailable to the organization. The endpoint is right, but the `model` value contains a typo. The developer replaces it with a valid model ID, adds that check to the pre-send validation, and the call succeeds.